# Troubleshooting: an `@claude` comment in GitLab gets no reply

**Applies to:** Claude Code for GitLab CI/CD, a beta integration that GitLab maintains.

**Symptom:** Someone mentions Claude in an issue, a merge request (MR) or a review thread, and Claude Code never responds.

**Check 1: did a pipeline start?** Claude Code runs inside a CI/CD job, so nothing happens until a pipeline is triggered. A pipeline can start from a manual run, from an MR event, or through a note event listener or webhook. Confirm that the route your project relies on actually fired before looking at anything inside the job.

**Check 2: is the mention written correctly?** The comment has to contain `@claude`. Writing `/claude` with a slash is the wrong form. A correct comment is still not enough by itself, because the mention trigger must also be configured for the project.

**Check 3: are the provider variables present?** A job that lacks its credentials can leave the comment unanswered. Open **Settings** → **CI/CD** → **Variables** and look for `ANTHROPIC_API_KEY` if the project uses the Claude API. If it uses Amazon Bedrock or Google Cloud's Agent Platform, look for that cloud provider's variables instead.

**Related symptom: an authentication error with the Claude API.** A key that is present can still be rejected. When a job that uses the Claude API reports an authentication error, confirm that the value in `ANTHROPIC_API_KEY` is valid and has not expired. Keep any replacement key in a masked CI/CD variable, and never commit it to the repository.